**Creating Jira Cloud issues, in bulk or singly**

Up to 50 issues can be created at once by sending this body to `POST /rest/api/3/issue/bulk`:

```
{"issueUpdates":[{"fields":{...}}, ...]}
```

A single issue uses one `{"fields":{...}}` object with `project.key`, `issuetype` (name or id), `summary` and a `description` in Atlassian Document Format (ADF, a JSON tree). It can also hold `priority`, `labels`, `assignee.accountId`, `components`, `fixVersions`, `parent.key` and custom fields named `customfield_NNNNN`. As documented in the `jira-api` skill of Anthropic's Jira plugin (anthropics/claude-tag-plugins), the response is `{key,id,self}` and the endpoint is `POST /rest/api/3/issue`.